`user.message` is the event type that carries a user's message into a Claude Managed Agents session. With the `ant` CLI, the event is passed to `ant beta:sessions:events send` in the `--event` flag, and its `content` list holds a block of type `text`. The `--session-id` value is the `id` returned when the session was created.

```bash
ant beta:sessions:events send \
  --session-id session_01JZCh78XvmxJjiXVy3oSi7K \
  --event '{type: user.message, content: [{type: text, text: "Summarize the benefits of type safety in one sentence."}]}'
```